Without a register of the AI it is running, a team can neither review impact assessments systematically nor respond quickly to an incident. That register is the model inventory, and its absence is treated as the first thing to fix when the ai-governance-legal plugin finishes setup. The ranking comes from the plugin's cold-start-interview skill in anthropics/claude-for-legal, which tells Claude to flag governance gaps explicitly and without softening them.